`domain_error` is where an executor subclass in Claude Commerce Agents (Anthropic's anthropics/commerce-agents repository) maps a backend's own exception class into a tool result. It matters for multi-step flows such as verifying identity, checking eligibility and then submitting, or holding seats and then confirming. The backend stores the flow's state keyed by session and raises its exception when a call comes before the step it depends on. After the mapping, the tool result names the missing step rather than looking like a system failure, so the model can tell the customer what comes first.